Less than 30 MB, counted before compression, is how much one custom Agent Skill may contain when it is sent to a Claude Platform workspace. Within that limit you can send the files one by one as file objects, or pack them with a command like `zip -r financial_skill.zip financial_skill/` and send the archive. When the starting point is a directory, the tools for it are the CLI's `ant apply`, the Rust SDK's `Upload::from_dir()` and the Python SDK's `files_from_dir()`.

```python
from anthropic.lib import files_from_dir

files = files_from_dir("financial_skill")
```